# Where Cowork conversation history is stored

While tidying up after a finished project, Lucia, an admin at an architecture studio, looks for one central place to clear out old Claude Cowork conversations. The studio has a Team plan with Chat and Cowork as separate options, and most architects run tasks on their own laptops.

She won't find such a control for those tasks. On Team and Enterprise plans, local sessions are ones where Claude's work runs on the user's computer, and Cowork stores their conversation history on that computer. This data is not subject to Anthropic's standard data retention policies, and admins cannot centrally manage or delete it.

Sessions in the cloud, which run on Anthropic's infrastructure instead of members' machines, are stored differently: their sessions and files are saved to the member's Claude account. Lucia's first question for any conversation is therefore whether it ran locally or in the cloud.